An MCP Server, in the Model Context Protocol (MCP), is a specialized interface to an outside service. The data or functionality is implemented by that service, and the MCP Server provides access to it by exposing tools, prompts and resources in a standardized way. An MCP Server for GitHub, for example, makes GitHub's functionality reachable for an application that uses Claude.